**Can someone show me, in Python, how to turn a list of request times into an approximate prompt-cache hit rate for the Claude API? We have no token data.**

Simulate a TTL walk, where TTL is how long a cache entry lives. Sort the timestamps and count a hit whenever the gap to the previous request is <= TTL:

```python
def hit_rate(timestamps, ttl):  # both in seconds
    ts = sorted(timestamps)
    hits = sum(b - a <= ttl for a, b in zip(ts, ts[1:]))
    return hits / len(ts)
```

The comparison is against the preceding request, not the one that first wrote the entry, because cache reads refresh the entry. A steady stream of requests therefore keeps hitting as long as no single gap exceeds the TTL. The result is an estimate, so label it as one.